A sales rep named Chloe already uses connectors in her own claude.ai account. She'd like Claude to use them when she asks it something in a Slack channel, so she files a ticket asking the admin to wire them up.

The admin has nothing to set up. Claude Tag, which is Claude working in Slack channels on Team and Enterprise plans, supports personal connectors after launch: Claude can use a member's own claude.ai connectors for that member's requests in a channel. No connection is made in admin settings for them. Chloe approves that use herself.

Her connectors serve her own requests. The other route to tools is different: there, a tool is connected on the Claude Tag admin page with credentials that belong to Claude rather than to a person.